**One of our engineers never touches chat and lives in Claude Code. I figured daily active users only meant people who chat, so is she invisible?**

She counts, provided her sessions meet the criteria. The Claude Enterprise Analytics API treats a user as active for a day when any one of these is true:

- They sent at least one chat message in Claude.
- They had at least one Claude Code session, local or remote, that is associated with your Claude Enterprise organization and included tool use or git activity.
- They had at least one Cowork session with tool use or message activity.

A day with a qualifying Claude Code session makes her active without any chat. A Claude Code session with neither tool use nor git activity doesn't qualify on its own.